**Q: My progress bar for Artifact downloads needs the total size up front, but the Compliance API response doesn't seem to give one. Am I calling the wrong endpoint?**

The endpoint is probably right. In Anthropic's Compliance API, Download Code Artifact Content is `GET /v1/compliance/apps/code/artifacts/{artifact_id}/content`, where `artifact_id` is a tagged ID such as `cart_abc123`. It streams the Artifact's current content as the response body, in chunks, and it sends no `Content-Length` header. Your client has to read chunks until the stream ends rather than count down from a known total.

```bash
curl https://api.anthropic.com/v1/compliance/apps/code/artifacts/$ARTIFACT_ID/content \
    -H 'anthropic-version: 2026-10-21' \
    -H "Authorization: Bearer $ANTHROPIC_COMPLIANCE_API_KEY"
```

A Claude Doc or a Claude Sheet also needs the query parameter `multi_file_format=zip`.